**Is there any way to offer EFS without vetting customers one at a time?**

Yes, when two conditions hold: your offering is non-promptable, and you hold the key and bucket. An offering is promptable when end users can send open-ended prompts and get open-ended output, so non-promptable means they can't. On Claude Platform, Enterprise Frontier Safeguards (EFS) then involves no customer eligibility check. You use one user profile, the API record whose ID each request carries, for your whole application.

Cloud platforms are different. There, and this includes Claude Platform on AWS, you ask your account team first. A customer who holds their own key and bucket must still be eligible. EFS for customer traffic is in beta, and your company needs Anthropic's approval to offer it.